**We have a homegrown tracing transport that wraps another transport, plus an auth flow and some event hooks. How deep does the `httpx2` change go for `anthropic` 1.x?**

It goes through every layer. With the `anthropic` Python SDK 1.x, which runs on `httpx2` (the maintained fork of `httpx`), converting only the outermost object given to `Anthropic(...)` is not enough. Re-base the `BaseTransport` subclass, the inner `HTTPTransport()` it delegates to, the `Auth` flow and the annotations on your `event_hooks` callables.

```python
import httpx2

class TracingTransport(httpx2.BaseTransport):  # was httpx.BaseTransport
    def __init__(self):
        self._inner = httpx2.HTTPTransport()  # was httpx.HTTPTransport()

    # the rest of the class stays as it was
```

Pay attention to the inner transport: a wrapper that still delegates to an old-`httpx` transport hands the SDK `httpx.Response` objects.